# Troubleshooting: the Messages API returns an error after you edit earlier context

**Symptom.** A multi-turn Messages API request fails. It includes a thinking block (Claude's encrypted reasoning from an earlier turn), and your code changed something that came before that block.

**Likely cause.** Preserved thinking is in effect. For affected accounts and models, the default result of modifying the system prompt, tools or messages ahead of a prior thinking block is an error.

**Confirm that the rule applies to you.**

- If the request uses Claude Fable 5.2 or Claude Mythos 5.2, it applies, however old your API account is.
- If the request uses Claude Fable 5.1, Claude Opus 5.5, Claude Sonnet 5.5 or Claude Haiku 5.5, it applies only when the account was created on or after August 31, 2026 (00:00 UTC). Older accounts are not subject to it on these four models.

**Short-term workaround.** You can opt in to having the affected thinking blocks dropped. The modified request then succeeds, and the model answers without seeing the dropped blocks, so the conversation or task carries on. The API response tells you which blocks were removed.

**Warning.** Dropping blocks can raise output token use significantly. Treat it as a stopgap that keeps traffic flowing while you update the integration, and don't leave it on as a long-term setting.

**Lasting fix.** Find the code that rewrites earlier parts of the conversation and change it so that each thinking block is returned with the system prompt, tools and messages that produced it.